Claude Opus 5.5 was run alone at three effort levels on Anthropic's internal defect-search benchmark, ten runs each on Claude Managed Agents. Scores are mean F1, a measure combining precision and recall.

| Effort | Mean F1 | Cost per run |
| --- | --- | --- |
| `low` | 0.489 | $38 USD |
| `medium` | 0.827 | $200 USD |
| `high` | 0.850 | $236 USD |

Going from `medium` to `high` added 2.3 points (95% interval 0.7 to 3.9), while staying at `medium` cost 15% less.